**A TypeScript frontend team and a Go backend team compare preview code**

Two teams rendering live agent text from Claude Managed Agents (beta) may notice that one codebase holds a lookup table of in-progress messages while the other has none. The difference comes from the SDK accumulator helpers. In TypeScript, as in Python and PHP, the developer maintains a map by event `id` and folds every delta into the matching entry. In Go, as in Java, Ruby, and C#, the helper does that keying (`ID` in Go and C#). Neither team writes bookkeeping for the content-block `index` (`Index` in Go and C#).